**Do Claude model IDs keep the dot from the version number?**

*I'm filling in a config file and wrote `claude-opus-5.6` from memory.*

Swap the dot for a hyphen. The Claude API model IDs are lowercase and hyphenated throughout:

- `claude-fable-5-2` is Claude Fable 5.2, the most capable model.
- `claude-opus-5-6` is Claude Opus 5.6, meant for complex projects.
- `claude-sonnet-5-6` is Claude Sonnet 5.6, for everyday tasks.
- `claude-haiku-5-5` is Claude Haiku 5.5, the fastest.

Whichever ID goes in your config, the model accepts text and images, produces text, works in multiple languages and supports tool use. Organizations that use zero data retention should check the data retention requirements before choosing Claude Opus 5.6 or Claude Fable 5.2.